**One list, five languages: enabling several Claude betas**

When a request to the Claude API needs more than one experimental feature, five of the SDKs collect the beta names in a single list. C# assigns it with a capitalized name, `Betas = ["feature1", "feature2"]`. PHP writes `betas: ['feature1', 'feature2']`. Ruby and TypeScript share the form `betas: ["feature1", "feature2"]`, while Python uses an equals sign, `betas=["feature1", "feature2"]`. Here `feature1` and `feature2` stand in for real beta names. In each case the list belongs to the `betas` input of a call made through the SDK's beta namespace.